**`jwks_polling_disabled_at`**

`jwks_polling_disabled_at` is an attribute of issuers in the `anthropic_federation_issuers` data source of the Anthropic Terraform provider. If set, Anthropic's JWKS (JSON Web Key Set) poller has paused polling for that issuer after repeated fetch failures. Once the upstream JWKS endpoint is fixed, polling is re-enabled by sending this via the issuer update endpoint (POST):

```
jwks_polling_disabled: false
```

An OAuth caller cannot send it when the issuer backs a rule with any scope other than `workspace:developer` or `workspace:inference`. Use a Console session in that case.